# Review notes on a draft agent README for agent-sdk-workshop

A contributor has drafted a README for a hypothetical refund-review agent and wants it checked against the template at `extend/_template/README.md` in anthropics/agent-sdk-workshop. The draft reads:

```markdown
# Refund Reviewer

This agent reviews refunds. It has several tools. It is flexible.

## The scenario
Some mock refund requests.

### Good test prompts
- "Review today's refund requests"

## The edge case to watch
Some requests are tricky.
```

**Opening.** The agent's name as the title is correct. The description needs work: the template calls for one sentence covering both what the agent does and who it's for. The draft uses three sentences and never names its audience.

**The scenario.** A mention of mock data is only a start. This section should describe what is in that data and what situation the agent is handling. It should also answer two questions: what does a human doing this job have open on their screen, and what decision are they trying to make?

**Good test prompts.** The draft supplies only the default task. Three more kinds are expected: a variation that tests a different path, something that should be easy, and something that should be hard.

**The edge case to watch.** Calling requests "tricky" gives readers nothing to observe. The template wants a scenario where the obvious move is wrong, along with an account of what a lazy agent does, what a well-prompted agent does, and where the signal is hidden in the data. For this agent, the author should point to the specific request in the mock data that looks routine and identify the detail that changes the right answer.